**Hyphen or underscore on Amazon Bedrock?**

Two similar spellings carry the names of experimental Claude features on Amazon Bedrock, and the API being called decides which applies. The hyphenated one is an HTTP header, `anthropic-beta`, used by Claude in Amazon Bedrock on `bedrock-mantle` endpoints. The underscored one is an array in the request body, and it is where the InvokeModel API finds betas, since that API does not read them from a header. Each name occupies its own element of `anthropic_beta`:

```json
"anthropic_beta": ["feature1", "feature2"]
```